**Q: If I change `user_id` on an `anthropic_beta_rbac_group_member`, the Anthropic Terraform provider just edits the existing membership in place, right?**

No, that change is a replacement. In the Anthropic Terraform provider (`anthropics/anthropic`, in public beta), `anthropic_beta_rbac_group_member` represents a User's membership in an RBAC Group, and it has two required arguments, both of type String:

- `rbac_group_id` is the ID of the RBAC Group.
- `user_id` is the ID of the User.

Neither argument can be updated in place. When you change `user_id`, Terraform destroys the resource and re-creates it with the new value. The same applies to `rbac_group_id`, so pointing the membership at a different group also destroys and re-creates the resource.